When a user of the SearchAtlas Toolkit plugin for Claude works on SEO, a Google Business Profile (GBP), PPC / Google Ads or content generation, among other tasks, one skill is meant to be used, according to its own description. It supplies the toolkit's parameter reference together with its golden rules and foundational routing rules. That skill is named `using-searchatlas`.